Pairing local reference content with dynamic documentation lookups produces what the marketplace listing for Claude's Microsoft Docs plugin calls a hybrid knowledge package. Users can build a custom package of this kind for a specific Microsoft technology. Of the three skills that come with the plugin, the one that helps with building these packages is named microsoft-skill-creator.